The effective endpoint of the Spend Limits API, `GET /v1/organizations/spend_limits/effective`, covers all current members of a Claude Enterprise organization. Each member's row holds three pieces of information: the effective spend limit after resolution through the hierarchy of scope levels, a `source` field naming the level that limit was resolved from, and the member's period-to-date spend. As a `GET` endpoint, it requires an Enterprise Admin API key with the `read:spend_limits` scope.